A ticketing company for small theaters has a PHP storefront, a Java back office and several other services, all charging theaters for their own Claude usage. The lead wants one cheat sheet for catching refusals.

For linked billing (Claude Platform OAuth, beta, Claude API), the Anthropic SDK names differ by language:

| SDK | `402` | `403` | Error code |
| --- | --- | --- | --- |
| Java | `PaymentRequiredException` | `PermissionDeniedException` | `errorCode()` |
| PHP | `PaymentRequiredException` | `PermissionDeniedException` | `getErrorCode()` |
| C# | `AnthropicPaymentRequiredException` | `AnthropicForbiddenException` | `ErrorCode` |
| Ruby | `Anthropic::Errors::PaymentRequiredError` | `Anthropic::Errors::PermissionDeniedError` | `error_code` |
| Go | `*anthropic.Error` | `*anthropic.Error` | `ErrorCode()` |

The C# name for `403` says "Forbidden" rather than "PermissionDenied". Go has a single type for every status, so a Go service checks `StatusCode` to learn whether it got a `402` or a `403`, then calls `ErrorCode()`.